Two jobs at a travel-itinerary company run under the same IAM role, yet only one of them is meant to call Claude. Checking the role name can't tell them apart, and the developer is looking for something more detailed to test.

The company uses Workload Identity Federation (WIF), in which a workload authenticates to the Claude API with a token from the AWS STS `GetWebIdentityToken` API. Besides the role ARN in `sub`, that token carries a claim named `https://sts.amazonaws.com/`. The claim contains `aws_account`, `org_id`, `principal_id`, and any `request_tags` the caller passed.

A federation rule, which maps matching tokens to an Anthropic service account, can match on those values with a `condition` written in Common Expression Language (CEL). The itinerary job could pass a tag when requesting its token, with the rule's `condition` matching on `request_tags`.